Once the sample programs were running on his handheld, a game design student asked whether that was the end of the exercise. At the Code w/ Claude 2026 Makers Station it was not. After the pre-made projects have been flashed (loaded) onto the M5Stack Cardputer, the final instruction reads: "Explore the projects on your device, then use Claude Code to iterate, extend, or build something new."

So the student first tries the projects on the Cardputer itself, and then returns to Claude Code with one of three aims: reworking a project, adding to it, or starting a different one. The method is the same as in the rest of the "Build with Claude" activity, where the person tells Claude what to build and Claude writes the code and flashes it over.